**Q: Skills support and running tools from Ruby. Which versions?**

The Anthropic Ruby SDK added them in two releases in the last quarter of 2025. Support for Agent Skills came in version 1.12.0 on 2025-10-16. The run-tools implementation followed in version 1.14.0 on 2025-11-07. Each was the only feature listed for its release. A project on 1.12.0 or 1.13.0 has Agent Skills support but predates the run-tools implementation, so 1.14.0 is the first version of the Ruby SDK that includes both additions.